# Who wrote a `user` message in a remote session transcript?

The Compliance API gives Claude Enterprise organizations transcripts of remote sessions, which include Cowork in the cloud, Claude Tag, and the new projects experience. Each message has a `role` of `user` or `assistant`. A `user` role does not establish that a person typed the message.

## Messages from outside a person's turn

In Claude Tag, a session can receive messages from other Claude sessions and Slack posts from other bots. Most of these are returned as `user` messages carrying a `delivery` object, which describes how the message arrived and names the sender where one was recorded. The reverse inference fails: a message without `delivery` may still not be from a person. It can be a post that an app made through someone's Slack account, or an answer Claude gave in that person's own session.

## Text added by Anthropic

Anthropic's servers can add text for Claude to a `user` message in any remote session. Some of it is left out of the transcript, and what remains is not always marked. In Claude Tag and the new projects experience, part of it appears between XML-style tags within a `text` block:

* `<system-note>` wraps a note for Claude, for example on handling the message or on what changed in the session.
* `<session-context nonce="...">` wraps session instructions and context, such as a project's instructions and memory. It usually opens the first `user` message and can be all of it. The closing tag repeats the `nonce` attribute.

Some or all of the text between Anthropic-added tags can be omitted without any field saying so, leaving a pair like `<system-note></system-note>`. Because a person can type the same tags, they prove neither authorship nor, when empty, omission. Scans and reviews should cover the text between them.